**Results of the `ssh` terminal test for Claude Desktop**

The `ssh` command, run in a terminal on your computer to test a connection that fails in Claude Desktop, has four possible results.

- It connects: check whether you use one of the SSH setups that work in a terminal but not in Desktop.
- It asks or warns about the host key, the key the machine presents: check that key before you answer.
- It isn't found in PowerShell: install Microsoft's OpenSSH client.
- It fails too: send the output to the remote machine's administrator or your network administrator.